The Usage and Cost Analytics API reports how many tokens a Claude organization uses and what that use costs. It is not limited to one type of organization. A Claude Console organization, used for building with the Claude API, can report through it, and so can a Claude Enterprise organization, used for Claude apps such as claude.ai. A program gets its credential first and then calls the API.